**Organization settings that rule out Claude Tag**

Having the HIPAA configuration applied to Claude Code (local mode) and Cowork (local mode) makes an organization ineligible for Claude's Slack product. A policy of customer-managed encryption, known as CMEK, has the same effect. Either condition by itself is enough, and so is having Zero Data Retention (ZDR) turned on. The product these settings exclude is Claude Tag, where Claude works in Slack channels under its own service accounts.